Work that Claude carries out on the member's own computer, with code kept inside an isolated virtual machine, is called a local session in Claude Cowork. Team and Enterprise organizations have two possible locations for Cowork sessions: locally in this manner, or in the cloud, where the tasks are moved off the member's machine.